**The `revision` setting of an MCP extension**

`revision` is a setting that a Model Context Protocol (MCP) extension may carry. Under SEP-3392 (Extension Lifecycle, created 2026-09-25), where it is present, it lets a peer refuse a revision it does not know. This guards against misparsed data, because Experimental and Beta extensions can make breaking changes while keeping one identifier. The setting is not always present, and implementations MUST still validate extension data as SEP-2133 requires.